# Design note: the `imap_uid` column in the email-agent demo

**Context.** The email-agent demo, part of the anthropics/claude-agent-sdk-demos repository, stores messages in an `emails` table. When that schema needs to evolve, the change is written as an SQL migration file and placed in the `database/migrations` directory.

**The change.** A migration named `add-imap-uid.sql`, dated 2025-10-28, added a column called `imap_uid` to the `emails` table. IMAP is the protocol used to work with messages on a mail server, and a UID is the identifier that the IMAP server has for a message. The column stores that server UID alongside the email.

**Why the column exists.** With the UID saved locally, the demo can perform IMAP operations directly on a message instead of searching for it first. The operations this enables are:

- starring a message
- archiving a message
- marking a message as read

**Lookup speed.** The database has an index on `imap_uid`. An index is a structure that helps the database find rows by a column's value, and this one improves lookup performance for IMAP operations.

**Effect on stored data.** Migrations in the email-agent demo are additive, which means they don't delete data. Applying `add-imap-uid.sql` extends the `emails` table with a column, and the emails that were already stored remain in the table.